**Timeline: one deployment across three weeks**

In the Claude Managed Agents beta (header `managed-agents-2026-04-01`), a deployment starts sessions of an agent on a cron schedule. This illustrative timeline follows one that reports on flaky tests.

**Week 0, creation.** The request names the required `agent` (any shape that CreateSession accepts) and the required `environment_id`, then supplies the task and the schedule:

```json
{
  "name": "Flaky test report",
  "agent": "agent_abc123",
  "environment_id": "env_abc123",
  "initial_events": [
    { "type": "user.message", "content": [{ "type": "text", "text": "Report this week's flaky tests." }] }
  ],
  "schedule": {
    "type": "cron",
    "expression": "0 20 * * 5",
    "timezone": "America/New_York"
  }
}
```

The response carries `status`, `paused_reason` and `schedule.upcoming_runs_at`. The owner reads the last of these, the next fire times, to confirm that the expression and timezone land on Friday evenings.

**Week 1, first fire.** The deployment has no `budget`, so there is nothing to copy and the fired session has no cap. The owner considers adding one through a session update and finds that route closed: a session's `budget` is create-only, and an update can only change or remove one that is already there.

**Week 2, a cap is added.** The owner adds a `budget` to the deployment, which is allowed even though none existed. Each session that the deployment fires gets a copy of it.

**Week 3, cleared and restored.** The budget is cleared for one unusually large run and then added back. A deployment permits that round trip; a session's budget can be removed by update but never added by one.